"Make an animation about our fundraising year," wrote Carlos, who manages donor relations at a food bank. What came back was generic, and it ran longer than his slot at the annual dinner allowed. He had given Claude almost nothing to work with.

Carlos was using Claude Motion, available in beta on Team and Enterprise plans, and it gives better results with a fuller brief. A good prompt covers three things: who will watch the animation, where it will play, and roughly how long it should be. Attaching the report, data or images Claude should draw on means the animation gets built from his own material.

On the second try he attaches the annual report and volunteer photos, then writes, "Make a 40-second animation for donors, to play on the big screen at our annual dinner."